**Combining `user.mcp_elicitation_response` with other events (Amazon Bedrock)**

`user.mcp_elicitation_response` restricts what else a beta Send Events request to a Managed Agents session on Amazon Bedrock may contain. It can share the `events` array with other `user.mcp_elicitation_response` events and with `user.interrupt` events, and any other type makes the request fail with a 400 error. The request also fails with a 400 error if the service does not support MCP elicitation. Events apply in the order sent, so an `accept` followed by a `user.interrupt` that reaches the thread makes no tool call.